**`url_policy` and `file_policy` on the browser toolset**

`url_policy` (TypeScript: `urlPolicy`) is a constructor option of the beta browser toolset class in the Claude Python and TypeScript SDKs. It holds the URL policy you write, and the SDK calls that policy before each `navigate` to a URL. A second option, `file_policy` (TypeScript: `filePolicy`), sets the upload roots and download path exposure. Neither option is taken by the computer toolset class.